**Q: Programmatic tool calling or standard tool use: what are the signs that I should switch?**

Two signs point to programmatic tool calling (PTC) on the Claude API. The first is a task that needs many sequential tool calls. Standard tool use spends one round trip per call, and each adds latency and tokens. The second is large intermediate results that you want filtered before they hit the context window, since standard tool use places every result in Claude's context. PTC addresses both: Claude writes a script that invokes tools as functions in the code execution container, results flow back to the script, and only its final output reaches Claude. Either sign alone is a reason to choose PTC.